Before a first call to Claude through the `bedrock-mantle` endpoint, your AWS account must be allowed to use the specific Claude models you have in mind. The setting to enable is Amazon Bedrock model access, and Claude in Amazon Bedrock requires it. If you also want a tool for managing credentials, install and configure the AWS CLI, though you can go without it.